**Is there a way to let Claude Desktop updates reach our fleet a bit later than everyone else, without blocking them completely?**

Use the `releaseChannel` managed-configuration key, an enum available since Claude Desktop 3.1623.0. It accepts two values:

- `stable`: devices take each release as it rolls out. This is the default, and it also applies when the key is unset.
- `staggered`: devices update less often, usually on Thursdays, and typically run 7 to 14 days behind `stable`.

The delay covers everything in a release. Devices on `staggered` receive features and fixes later than devices on `stable`, and that includes security fixes. Write the value in lowercase, and note that the key has no effect on Linux or Microsoft Store installs.